Middleware in the Anthropic SDK is code that runs before the HTTP client sends a request and again after the HTTP client receives the response. When a client has several middleware, they run in registration order, and each one wraps the next. The first one registered runs its "before" code ahead of all the others and its "after" code once all the others have finished.

```python
from anthropic import Anthropic

# first and second are middleware functions; first wraps second
client = Anthropic(middleware=[first, second])
```